"Send me the list of what this app has to reach," the network engineer tells Sunil, who is rolling out Claude Desktop with a third-party inference provider at a manufacturing plant. Sunil's first idea is to watch outbound traffic for an afternoon and note the destinations by hand.

Claude Desktop's in-app configuration window saves him that work, because it computes the network egress allowlist, the outbound destinations to permit, for the settings he entered. To hand it over, he opens the **Export** menu and picks **Firewall allowlist**, which produces a `.txt` file intended for the firewall or network team. He reaches the window by choosing **Help → Troubleshooting → Enable Developer Mode** and then **Developer → Configure Third-Party Inference…**.